**Fetching or editing one credential in Claude's beta Vaults API: which endpoints?**

One path serves both purposes, and it carries two identifiers: `{vault_id}` for the vault and `{credential_id}` for the credential inside it. A GET request on that path retrieves the credential, and a POST request on it updates the credential:

```
GET /v1/vaults/{vault_id}/credentials/{credential_id}
POST /v1/vaults/{vault_id}/credentials/{credential_id}
```

The Claude API reference calls these operations "Retrieve a Credential" and "Update a Credential". Updating with POST is consistent across the beta Vaults API, since a vault is also updated by a POST request, sent to `/v1/vaults/{vault_id}`.